**Q: Low effort cut our Claude API response times, yet tokens per second on the dashboard barely moved. Where did the savings come from?**

They came from a smaller token count. Effort controls how many tokens a Claude model spends on thinking, text and tool calls. At a lower level the model produces fewer of them, and since output tokens are written one at a time, each call ends sooner. Output speed, the rate at which tokens arrive, stays roughly where it was, which is why your throughput chart looks flat.

The saving has a price: a lower level gives up some capability in exchange for those fewer tokens. Run your eval at the new level to confirm that answers still meet your quality bar.